**Decision guide: is the DCF model ready to deliver?**

These questions apply the standards that the dcf-model skill, part of Anthropic's financial-services GitHub repository, sets for the discounted cash flow (DCF) workbooks that Claude builds.

**Can Excel's Data Table feature populate the sensitivity tables?** No. The skill calls Data Table (Data → What-If Analysis → Data Table) a specific Excel tool that can't be used. What it means by a sensitivity table is a plain grid holding a formula in each cell.

**Is a note telling the user to run Data Table acceptable?** It is not. Such a placeholder depends on manual intervention, which means the model cannot be used immediately on delivery and is not client-ready.

**What if 75 or more formulas seem too complex to write?** The skill labels that thought a rationalization and instructs Claude to reject it. The 75 formulas are a required part of the deliverable. They share one pattern, with only the row and column values changing, so a loop in Python with the openpyxl library produces them:

```python
# Pseudocode for populating sensitivity table
for row_idx, wacc_value in enumerate(wacc_range):
    for col_idx, term_growth_value in enumerate(term_growth_range):
        # Build formula that uses wacc_value and term_growth_value
        formula = f"=<DCF recalc using {wacc_value} and {term_growth_value}>"
        ws.cell(row=start_row+row_idx, column=start_col+col_idx).value = formula
```

**Which errors deserve a check before delivery?** The skill's top 5 list covers them. Off-target formula row references are prevented by defining all row positions before writing formulas. Missing cell comments are avoided by adding them as cells are created. Simplified sensitivity tables give way to full DCF recalculation formulas. Wrong scenario block references are caught by confirming that IF formulas pull from the correct Bear/Base/Bull blocks. A model with no borders needs professional section borders added.